**How Claude service partners state their size and reach**

Organizations that want outside help rolling Claude out company-wide can turn to the service partners page of the Claude Marketplace on claude.com, which presents its firms as certified experts. The directory shows 420 partners in all. Every entry has a tier label, and Global Premier, Preferred and Select are among the labels used. Many entries also include figures that the firms report about themselves, and four examples show how much these vary.

Accenture, a Global Premier partner, gives a headcount of 779,000 people. It presents itself as a global professional services leader that helps enterprises reinvent with AI, cloud and digital technologies, working through strategy, consulting, technology and operations worldwide.

In the Select tier, adesso SE reports more than 11,300 employees across the DACH region and Europe and describes itself as one of Germany's largest IT service providers. As an Anthropic partner, adesso says it joins 25+ years of industry expertise with agentic software engineering built on Claude.

Accedia, also Select, measures itself by geography instead of staff. The European AI and custom software development company, founded in 2012, says it is a trusted technology partner for clients across 20 countries on 5 continents.

10Clouds Financial Institutions, another Select firm, cites a team of 100+ experts in AI, banking and technology. This enterprise AI company uses that team and its proprietary AIConsole platform to help financial institutions and e-commerce organizations put Claude-powered solutions into production, including AI agents, AI workflows and agentic commerce solutions at scale.